Owen administers AD FS for a county library system. The relying-party trust for his LLM gateway is identified by the plain name `llmgateway`. He enters that name as the token audience in the Claude Desktop configuration, and AD FS finds no match.

In Claude Desktop on third-party (3P), the `resource` attribute of `inferenceIdpOidc` (since version 2.7032.0) must be one of the relying-party trust's identifiers when the provider is AD FS. A value with no scheme is sent as `https://<value>`, so Owen's entry goes out as `https://llmgateway`. A plain name or a GUID therefore does not match.

To fix it, he adds an `https://…` or `urn:…` identifier to the trust and enters that identifier in `resource`. The attribute is used only with `bearerTokenType` set to `access_token`, and users must sign in again after it changes.